`SELF_HOSTED_AGENT_PROXY_BLOCK_DANGEROUS_CLOUD_CALLS` names types of call that Claude Code's self-hosted Agent Proxy refuses when sessions make them as the proxy's cloud identity. It has no default. The value is `all`, or a comma-separated list drawn from `secrets`, `credentials`, `compute`, `storage`, and `read-only`. Refusal works on a best-effort basis. Two values reach further: `storage` and `all` can also refuse S3 and Cloud Storage copies made with other credentials.

```bash
export SELF_HOSTED_AGENT_PROXY_BLOCK_DANGEROUS_CLOUD_CALLS=secrets,credentials,compute
```